A warehouse shift lead was on the floor during the company-wide call and wants to watch it or read what was said. A short recap is not what he is after.

For that need, the zoom-mcp skill of the partner-built Zoom plugin in Anthropic's knowledge-work-plugins repository gives the pattern "Search Then Inspect Recording Resources". It is used when the user needs transcript-capable or playback-oriented resources after the target meeting has been identified. The sequence uses two Zoom MCP tools:

```text
Step 1:
search_meetings
  q: "all hands"
  from: "2026-03-01"
  to: "2026-03-06"

Step 2:
get_recording_resource
  meetingId: "MEETING_ID_OR_UUID"
```

The first call, `search_meetings`, locates the meeting from its topic and a date range. The second, `get_recording_resource`, follows only after the right meeting has been picked out, and its `meetingId` parameter is set to the meeting's ID or UUID.